Warp, the company behind an AI-powered terminal and agentic development environment, was founded in 2020 by Zach Lloyd, who is its CEO. An August 26, 2026 profile on Anthropic's Claude site lists its stack as Rust, Golang, GitHub Actions, the Claude Platform, and Oz, which is Warp's internal agent orchestration platform.